**Q: Does the Automations.app Discord plugin for Claude post to my server for me?**

It doesn't. Discord Messages Skills by Automations.app has no account connection and does no sending. According to its listing in the Claude marketplace, it consists of 15 instruction-only skills, which are there to help with drafting text. The kinds of text it covers are channel messages, announcements, replies, forum posts, event reminders and community notices for Discord. Because the plugin never links to a Discord account, what you get from it is a draft, and putting that draft into a channel happens outside the plugin.